`workspace_id` and `user_id` are the two path parameters of Get Workspace Member, a beta organization endpoint in the Claude API. Both are strings. `workspace_id` holds the ID of the Workspace, and `user_id` holds the ID of the User. They are written into the URL itself, with the Workspace first and the User last:

```
GET /v1/organizations/workspaces/{workspace_id}/members/{user_id}
```